**Q: I'm writing the schema for a tool that wraps a subagent, and I want to show what an order id looks like. I assume pasting in a real one from my data is a bad idea?**

Yes, it is. Step 4 of the skill in Anthropic's single-agent-loop-kit, which covers keeping a subagent and having the main agent call it as a tool, says not to put a real id in the tool's description or schema as an example. The reason it gives is that the main agent can quote that id to a user. The skill offers two alternatives: describe the format of the id, or use an example id that cannot exist. The warning covers both places, the description and the schema.